A `switch` statement over every stream event known today may be incomplete later, even though the application never edits its `anthropic-version` header. Code that uses the Claude API as its reference documents is generally safe from breakage by Anthropic, but that assurance leaves room for new variants to be added to certain outputs. Those outputs are called enum-like output values, and streaming event types are Anthropic's example of one.